# Federation rules in the Anthropic Go SDK

The Anthropic Go SDK (anthropic-sdk-go) exposes an organization's federation rules through `client.Organization.Federation.Rules`. A single rule is represented by the type `anthropic.FederationRule`, and five methods operate on rules: `New`, `Get`, `Update`, `List` and `Archive`. Each method takes a `context.Context` first and returns an `error` as its second result.

Two of the methods address the collection path, /v1/organizations/federation_rules. `New` sends POST there with an `anthropic.OrganizationFederationRuleNewParams` body and returns `*anthropic.FederationRule`. `List` sends GET there with an `anthropic.OrganizationFederationRuleListParams` query and returns `*pagination.PageCursor[anthropic.FederationRule]`.

The other three take a `federationRuleID` string and return `*anthropic.FederationRule`. `Get` issues GET /v1/organizations/federation_rules/{federation_rule_id}. `Update` issues POST to that same path, carrying `anthropic.OrganizationFederationRuleUpdateParams`. `Archive` needs only the context and the ID, and it issues POST /v1/organizations/federation_rules/{federation_rule_id}/archive.

## The workspaces of a rule

A nested service, `client.Organization.Federation.Rules.Workspaces`, handles the workspaces that belong to a rule. It has three methods:

- `List(ctx, federationRuleID, query)` takes `anthropic.OrganizationFederationRuleWorkspaceListParams`, calls GET /v1/organizations/federation_rules/{federation_rule_id}/workspaces, and returns `*pagination.PageCursor[anthropic.FederationRuleWorkspace]`.
- `Add(ctx, federationRuleID, body)` takes `anthropic.OrganizationFederationRuleWorkspaceAddParams`, calls POST on the same path, and returns `*anthropic.FederationRuleWorkspace`.
- `Remove(ctx, workspaceID, body)` takes `anthropic.OrganizationFederationRuleWorkspaceRemoveParams`, calls DELETE /v1/organizations/federation_rules/{federation_rule_id}/workspaces/{workspace_id}, and returns `*anthropic.OrganizationFederationRuleWorkspaceRemoveResponse`.

`Remove` differs from its two siblings in one respect: the string it accepts is the workspace ID, whereas `List` and `Add` expect the federation rule ID in that position.